A quiz or a planner is not a document, slide deck, design, spreadsheet, whiteboard, dashboard or animation, yet Claude can still build one beside the conversation. For work that falls outside the standard kinds, Claude creates what is called a custom artifact. Users don't have to know the kinds in advance: describing the job is enough for Claude to choose a fitting one, although stating a specific kind in the request works too.